**Our ops lead wants Safety Cases pulled from an Anthropic endpoint and pushed to our on-call rotation. We run an Enterprise Frontier Safeguards platform on Amazon Bedrock. Where do we start?**

Start at the S3 bucket, because on Amazon Bedrock, Enterprise Frontier Safeguards (EFS) Safety Cases come only as files. A Safety Case is raised when automated review finds possible misuse. Its Case file appears in the bucket under `review-cases/` and lists the flagged transcripts.

For alerts when a new Case arrives, use S3 event notifications. Prompt alerts matter because whoever holds the bucket should save a response as `review-responses/CASE_ID.json` within 7 calendar days of the Case's arrival. If Cases go unanswered and Anthropic can't reach you, that end customer might lose access to the models that EFS covers.